**Keeping personal Claude data out of the Enterprise workspace**

When a company claims its email domain for Claude Enterprise, a user may prefer not to bring any existing personal-account data into the organization's workspace. That is possible, but the data doesn't stay available where it was: the personal account is closed, and deletion of its contents follows Anthropic's data retention practices. The decision is permanent. Claude labels this option "Start fresh."